**Q: I thought you had to be a Maintainer before you could lead an MCP working group. Is that so?**

That is not required. SEP-2148 (MCP Contributor Ladder, created 2026-01-15) treats Working Group (WG) Leads and Interest Group (IG) Facilitators as a special form of community leadership in the Model Context Protocol project. Their job centers on facilitation and coordination rather than merge authority, and Maintainer status is not a precondition. The minimum rung on the ladder is Member.

SEP-2148 describes how these roles relate to the ladder, but it does not hold the full rules for running a group. Participation tiers, the decision-making process, meeting requirements and the group lifecycle are defined in its companion, SEP-2149: MCP Group Governance and Charter Template.